`items.actor.user_actor` describes the user behind a row of the Anthropic Terraform provider's `anthropic_effective_spend_limits` data source. Its `deleted` flag is true only when the underlying account has been deleted. `email_address` is null when the account is unavailable or has been deleted. `name`, the user's current display name, is null in those two cases and also when the account has no name set.

```hcl
data "anthropic_effective_spend_limits" "all" {}

output "user_actors" {
  value = [for row in data.anthropic_effective_spend_limits.all.items : row.actor.user_actor]
}
```